# validate_python

`validate_python` is the syntax validator for Python output in code-based grading, the technique for checking that code generated through the Claude API is valid. Written in Python itself, it parses the stripped text to an abstract syntax tree by calling `ast.parse(text.strip())`. A successful parse returns a perfect score of 10, and a `SyntaxError` returns 0.

```python
import ast

def validate_python(text):
    try:
        ast.parse(text.strip())
        return 10
    except SyntaxError:
        return 0
```